Noor comes from a codebase with loose typing habits, and her first patch to anthropic-sdk-typescript returns with several style comments. She wants the rules in one place before revising.

The style notes in the repository's CLAUDE.md ask for the following:

- Private members use `#name`, not the TypeScript `private` keyword.
- Functions return `unknown`, not `any`.
- Unions are narrowed with the discriminator, the field that tells the cases apart, not with a structural cast.
- `as never` and `as unknown as` casts are avoided unless absolutely necessary.

On one line Noor is sure the type checker is the one that is wrong, and she had silenced it with `@ts-ignore`. For that situation the notes call for `@ts-expect-error` with a reason, so the suppression fails when it is no longer needed. She swaps the directive and writes down why the checker is mistaken.